**OIDC tokens alongside the server API key**

OpenID Connect (OIDC) single sign-on adds a second way to authenticate to a self-hosted Claude Managed Agents server. By default the server accepts a single shared secret, the server API key. Once single sign-on is configured, a person or a service can present a token issued by your identity provider and act under its own identity. The server API key isn't retired: it stays valid as an administrator credential whose access equals that of the `admin` role.